The web-artifacts-builder skill, which Anthropic made so that Claude builds artifacts with multiple files and technologies like React, takes two steps to use in Claude.ai, according to Anthropic's November 12, 2025 article. The user enables the skill, then asks for it by name when building an artifact (interactive, editable content displayed alongside the chat). The wording Anthropic gave for the request is:

```
use the web-artifacts-builder skill
```